A hotel concierge kiosk always speaks first, greeting guests before they type anything. To replay the conversation to Claude, the developer inserts a fake guest line at the top of the history and runs a helper that glues back-to-back messages from the same side together.

Neither workaround is required by the Messages API. On October 8, 2024, Anthropic loosened its restrictions on the ordering of `user` and `assistant` turns in two ways. Consecutive `user` messages, or consecutive `assistant` messages, were from then on combined into a single message instead of causing an error. The first input message also no longer had to be a `user` message. The kiosk can begin its history with the greeting as an `assistant` message, drop the invented guest line, and pass along two guest messages in a row as they arrived.